An electronics startup lets Claude kick off circuit board autorouting. On dense boards the router sometimes never finishes, and after the assistant exits, the helper processes that the router spawned are still using the CPU.

The assistant relies on async tools on the Claude Messages API, where a slow call gets a running result right away and its final result later. Two changes apply when real work replaces the stand-in tool of Anthropic's async tool loop tutorial, which only sleeps for 10 seconds.

The first is a time limit on the slow work itself, so that every call ends. The second is a check of the cleanup code that runs when the loop stops. In the Python version, it halts work with `stop.set()` and `executor.shutdown(wait=False, cancel_futures=True)`. The developer should verify that cleanup can still stop the autorouter, child processes included.